Two credentials requests are sitting in a ticket at a 3D printing service. A developer who wants to pull the history of security sign-offs for the company's Claude organization has asked for two separate permissions, assuming that both are required.

One is enough. The history lives in the Activity Feed of Claude's Compliance API, which records changes to attestations, the values that an organization records for its controls on the Security posture page. Reading these activities takes a Compliance Access Key with either the `read:compliance_activities` scope or the `read:org_audit` scope.

Two other conditions apply whichever scope is chosen. The Compliance API must be enabled, and the key must cover the organization whose activities the developer wants to read. The ticket can therefore ask for one key, for that organization, with one of the two scopes.